The two AWS routes to Claude differ for one Sonnet model. Through Amazon Bedrock's `bedrock-runtime` it continues to be served, but on Claude Platform on AWS it was retired on Nov 30, 2026, the same day as on the Claude API, Microsoft Foundry and Anthropic managed Google Cloud. That model is Claude Sonnet 4.5, whose full ID is `claude-sonnet-4-5-20250929`.